The roll-forward skill in the Fund Admin plugin for Claude builds a roll-forward schedule for a balance-sheet account. The schedule follows one relationship: beginning balance plus activity less reversals equals ending balance. Each of those components is tied to the general ledger (GL). Month-end close packages are a stated use for the skill.